**Q: I figured that since Claude Code is sandboxed in a dev container, I can run `--dangerously-skip-permissions` on any random repo I clone and nothing bad can happen. Right?**

No. A dev container (an isolated Docker environment in which Claude Code's commands run) gives substantial protection, but no system is completely immune to all attacks. When you run Claude Code with `--dangerously-skip-permissions`, the container does not prevent a malicious project from exfiltrating anything accessible inside it. That includes the Claude Code credentials stored in `~/.claude`.

A repository of unknown origin is therefore the wrong candidate for this setup. Use dev containers only when developing with trusted repositories, and monitor Claude's activities while it works.